A hands-free reading app feeds Claude's streamed text to a speech engine. Its developer expects a continued reply to begin at the exact character where the earlier one broke off, and he is surprised to receive the opening of the paragraph again.

In Resumable Messages, in beta on the Claude API, the stream of the resuming request sends the incomplete block again from its start. For text that paused at "An ind", it looks like this:

```sse
event: content_block_start
data: {"type": "content_block_start", "index": 0, "content_block": {"type": "text", "text": ""}}

event: content_block_delta
data: {"type": "content_block_delta", "index": 0, "replayed": true, "delta": {"type": "text_delta", "text": "An ind"}}

event: content_block_delta
data: {"type": "content_block_delta", "index": 0, "replayed": false, "delta": {"type": "text_delta", "text": "ex speeds up"}}
```

The block opens empty, the earlier output returns with `"replayed": true`, and new output has `"replayed": false`. The app passes a replayed delta to the speech engine only if it hasn't already been spoken.